The Claude Console (API) setup for Claude Code bills usage per token to the organization and shows spend on the Console Cost page. Caps come in two forms: organization spend limits and workspace spend limits. Per-user reporting is available through the Console dashboard or through the Claude Code Analytics API.